**Telegram plugin for Claude Code: can I freeze the access config at startup? Any catch?**

Set `TELEGRAM_ACCESS_MODE=static`. Normally the plugin's server re-reads `~/.claude/channels/telegram/access.json` on every inbound message, so edits apply immediately. Static mode instead pins the access config to whatever was on disk at boot.

The catch is pairing, the flow in which an unknown sender gets a 6-character code that you approve with `/telegram:access pair <code>`. Pairing requires writes at runtime, so it is unavailable in static mode. Since the config is fixed at boot, the users you want to let through need to be in the file on disk before the server starts.